**The HIPAA configuration and Claude Code's starting mode**

The HIPAA configuration, when applied to an organization, goes with a default starting permission mode that depends on the Claude Code version. On v2.1.326 or later, terminal and VS Code sessions start in auto mode, where a classifier model reviews actions. On v2.1.285 through v2.1.325, a session that is eligible for the configuration starts in Manual mode, where Claude Code asks before most edits, shell commands and network actions.